**How do I actually give Claude access to a function in my API call? I've written the function but Claude doesn't seem to know it exists.**

A function that exists only in your code is invisible to Claude, so you have to describe it in the request. With the Claude API's Python SDK, add a `tools` parameter to `client.messages.create()`. That parameter takes a list of JSON schemas, and each schema describes a function that Claude is allowed to call.

```python
response = client.messages.create(
    model=model,
    max_tokens=1000,
    messages=messages,
    tools=[get_current_datetime_schema],
)
```

In this call, `get_current_datetime_schema` is the JSON schema for a function that reports the current date and time. Note that the list holds schemas, not the Python functions themselves. If you have several functions, put one schema per function in the same list.